# Worked example: startup model checks across three projects

A developer on Windows uses Claude Code with three Google Cloud projects through Google Cloud's Agent Platform, formerly Vertex AI. At every launch, Claude Code checks whether the project can use the models it intends to run.

**Project one: no pin, default model not enabled.** Claude Code displays a notice and runs the session on an earlier model version. Had no Opus version been available, it would have used a Sonnet model. The notice stops once the named model is enabled or a version of it is pinned.

**Project two: no pin, no quota for the default model.** Here requests can fail, and the way out is a quota increase or a pinned model version. She pins by giving specific Agent Platform model IDs to the `ANTHROPIC_DEFAULT_*_MODEL` variables in PowerShell:

```powershell
$env:ANTHROPIC_DEFAULT_OPUS_MODEL = "claude-opus-4-8"
$env:ANTHROPIC_DEFAULT_SONNET_MODEL = "claude-sonnet-5"
$env:ANTHROPIC_DEFAULT_HAIKU_MODEL = "claude-haiku-4-5@20251001"
```

With pins set, she also has the option of hiding older versions from the `/model` picker.

**Project three: older version pinned, newer version usable.** She carries the same shell pins over to a project that can invoke a newer Opus version. Claude Code prompts her to update the pin. She accepts, so Claude Code saves the new model ID in her user settings file and restarts. Some pins are exempt from this prompt, such as a pin in the `env` block of managed settings.